Where data can go, what the platform team already runs, who will maintain the agent after handover, and how much infrastructure a team wants and has capacity to manage: Anthropic's forward deployed engineers find these constraints usually decide where an agent is hosted, rather than the agent itself. Their playbook of December 7, 2026 lists three hosts for the runtime and infrastructure. One is a third-party provider. Another is Anthropic, through Claude Managed Agents in public beta. The last is the company's own infrastructure, where the agent runs on premises with the managed harness retained under Self-hosted Claude Managed Agents.